Floor drawings and production data do not always agree: the drawing can show a machine that no asset record matches, and the data can hold an asset that was never drawn. So that nothing disappears silently, both cases are kept and printed in lists beneath the plant schematic. That handling is specified for the floor view, part of the daily-production-report skill in Anthropic's Claude for Manufacturing plugin.